**I signed in with `ant auth login`, and my Ruby script called Claude fine for a while. Now every request gets an authentication error. Shouldn't the library refresh the login by itself?**

It doesn't. Signing in with `ant auth login` stores an access token, and the Anthropic Ruby SDK does not renew that token. Once it expires, requests fail with an authentication error, which matches what you describe.

Renewal happens outside the SDK, on the command line:

```bash
ant auth print-credentials --access-token > /dev/null
```

That command renews a token that has expired or is within 2 minutes of expiring. For a long-running Ruby process authenticated through `ant auth login`, plan for this step yourself.